Cost-reduction search, in its eval-driven form, has one central target for a Claude-powered app: a lower cost while quality stays the same or improves. It is the procedure that a hillclimb loop (an iterative search scored by an eval) follows when cost is the stated goal. Its usual setting is a migration from an older model and prompt to a current one. The method depends on an eval, meaning a test set that measures the app's quality, and an app that lacks one uses a separate no-eval checklist instead.